**Datadog dashboard list and shared dashboard endpoints**

`GET /api/v1/dashboard/lists/manual` returns Datadog dashboard lists. A neighboring endpoint, `GET /api/v1/dashboard/public/{token}`, returns a shared dashboard, which Datadog also calls a public dashboard, looked up by its token. Both are v1 read calls that the datadog-api skill in Anthropic's claude-tag-plugins repository documents among its dashboard endpoints, alongside the calls that list, fetch, create, replace and delete individual dashboards.